While prototyping a wine-label copywriting service, a developer fires raw HTTP requests at the Claude API from her laptop. Her habit is to paste a secret into each command by hand, and she would like to stop.

On a developer's own machine, Claude Platform's method of authentication is signing in with the CLI, the `ant` command-line tool. The command `ant auth print-credentials --access-token` supplies an access token, and shell command substitution places it inside the `Authorization` header as a bearer token:

```bash
curl https://api.anthropic.com/v1/messages \
  -H "Authorization: Bearer $(ant auth print-credentials --access-token)" \
  -H "anthropic-version: 2026-10-21" \
  -H "content-type: application/json" \
  -d '{
    "model": "claude-opus-5-6",
    "max_tokens": 1024,
    "messages": [{"role": "user", "content": "Write a back label for a dry rose."}]
  }'
```

The `$(...)` part runs `ant` each time the cURL command runs, so the command that she saves holds no pasted secret. This request goes to the Messages API and uses Claude Opus 5.6.